**More control without running a bucket**

A small team builds a chip-design review assistant on Claude. It has no wish to operate cloud storage for request data, yet it would like to hold the encryption key itself, or to take Anthropic's reviewers out of the handling of flagged cases.

Enterprise Data Controls on Claude Platform fits. It lets an organization that stays on Anthropic-managed storage use a customer-managed key or turn off Anthropic Human Review. The organization gets it by accepting the EFS and Enterprise Data Controls terms, which also grant Enterprise Frontier Safeguards (EFS), the beta Zero Data Retention offering.

The two shouldn't be confused. EFS requires the customer's own bucket. A workspace on Anthropic-managed storage isn't on EFS, since Anthropic stores encrypted copies of its prompts and responses.